**`ttl` on individual blocks**

`ttl` can differ from block to block in a Claude API prompt only when the cache breakpoints are explicit `cache_control` markers. Automatic caching, the top-level field, offers no per-block control. Order matters: entries with the longer TTL must appear before shorter ones, so a 1-hour entry precedes any 5-minute entry. Here the second marker uses the 5-minute default:

```json
"system": [
  {"type": "text", "text": "<stable instructions>", "cache_control": {"type": "ephemeral", "ttl": "1h"}},
  {"type": "text", "text": "<session context>", "cache_control": {"type": "ephemeral"}}
]
```